**Q: Got a profile ID in a Python variable. Shortest way to see where that customer stands with EFS?**

With the Anthropic Python SDK, retrieve the user profile and print its programs:

```python
client = anthropic.Anthropic()

profile = client.user_profiles.retrieve(profile_id)

print(profile.programs)
```

Here `profile_id` is the customer's user profile ID. The value that tells you where the customer stands with Enterprise Frontier Safeguards (EFS) is `programs.efs.status`, and it takes one of three values: `pending` when Anthropic hasn't decided, `active` when it approved, and `rejected` when approval was declined or withdrawn. If you later port this to C# or Go, the same value is `Programs.Efs.Status`. An empty `programs.efs`, which Python shows as `None`, means the customer has no status at all.